The database behind a beekeeping supply shop's chat assistant insists that each message from Anthropic belongs to exactly one flagged case. Its developer wants to know whether that rule is safe before writing the import.

The rule is too narrow. These messages are Safety Notices, served by the Safety Cases API, a beta part of the Compliance API. A Safety Notice may concern one Safety Case, several of them, or the organization as a whole, and the `case_ids` array names the Safety Cases involved. The table therefore needs room for many links and for organization-wide messages.

`kind.type` labels each notice. Three values are documented: `response_requested` (a request to respond), `warning` and `question`. Anthropic can introduce further kinds, so the importer should store an unfamiliar value instead of rejecting the notice.